Prosper Global's use of Claude in CARM, its Community Accountability Reporting Mechanism, was still in testing when the Claude case study was written, not a fully integrated production system. Results were checked case by case before anything live. The goal was a shared Claude Project containing the CARM grading guidance and standard prompts, so that a "focal point" (the staff member who handles feedback in a country) could get consistent translation, theme tagging, and a suggested grade. Prosper Global also planned to connect this to Zendesk, its CARM feedback management system.